**What are the knobs on `compact_20260112`? Lowest trigger allowed?**

The floor is 50,000 tokens. `compact_20260112` is the edit type for server-side compaction on the Claude API, which summarizes the conversation inside the API. It goes in the `edits` list of `context_management` and needs the `compact-2026-01-12` beta. This TypeScript tool runner uses the smallest permitted threshold:

```typescript
const runner = client.beta.messages.toolRunner({
  // ...
  betas: ["compact-2026-01-12"],
  context_management: {
    edits: [{ type: "compact_20260112", trigger: { type: "input_tokens", value: 50_000 } }]
  }
});
```

Besides the trigger, the options include `pause_after_compaction` and custom `instructions`. When you port a client-side threshold from the removed `compactionControl` (TypeScript) or `compaction_control:` (Ruby) option, raise any value under 50,000.